Two sister products at a laundry-pickup company lost the IAM roles that let Anthropic reach their Amazon S3 buckets. One bucket was deployed with Terraform, the other with CloudFormation. Both are customer-owned storage for Enterprise Frontier Safeguards (EFS, in beta), and in both the roles must come back exactly as they were, but the routes differ.

The Terraform owner can self-serve. The header of the bucket's Terraform file contains an apply command; run it again in the same folder as before, with the same region and values. If that folder is gone, contact the Anthropic account team at once.

The CloudFormation owner should leave the stack alone. Deleting it, updating it, and creating a second stack for the bucket are all ruled out. The step to take is contacting the Anthropic account team at once.